**Our company uses OneLogin for everything. Can we put Claude behind it on a Team plan, or is that Enterprise only?**

A Team plan works. OneLogin can act as the identity provider for single sign-on (SSO) with Claude on Team plans, Enterprise plans, and Console organizations that have a parent organization. The narrower feature is SCIM provisioning, where OneLogin creates, updates, and deletes user accounts in Claude for you. SCIM through OneLogin is offered only on Enterprise plans and eligible Console organizations. On your Team plan, then, people can sign in to Claude through OneLogin, but you skip the SCIM part of the setup and can use JIT (just-in-time) provisioning in its place.